**Q: How much faster did onboarding get at Anthropic once new employees could query an internal AI assistant?**

Anthropic reports two results for Ask Claude, the internal knowledge assistant it developed and connected to company documentation. Questions that previously required submitting tickets, which took days to resolve, now get answered in minutes. Time to productivity for new hires also improved significantly: Anthropic says employees can now become effective contributors within their first week because they can access institutional knowledge instantly. Both claims come from Anthropic's Enterprise AI Transformation Guide, which adds that HR teams can focus on strategic initiatives rather than fielding repetitive questions.